# Briefing: what a user is asked when connecting an exchange to Tres Finance

The tres-wallets-upload skill in the TRES Finance plugin for Claude Code collects exchange credentials in step EX-3 of its exchange flow.

**Reading first.** The step opens with a link to the Tres Finance Exchange Integration Guide: https://help.tres.finance/article/integrating-your-exchange-accounts-with-tres-finance. The user has already seen this link in step EX-1, at the start of the flow.

**Format.** The skill tells Claude not to render an HTML widget here. Credentials are requested in plain conversation, one field at a time or all in one prompt. The skill's template reads:

```
To connect <Exchange Name>, I need the following:

**Account Name** (required) — a friendly name for this account in Tres
**API Key** (required)
**API Secret** (required, will be stored securely)
**Tags** (optional) — comma-separated tags

Please provide these values. Keep API secrets private — do not share them in public channels.
```

**Labels.** A field whose name contains "secret", "private", "signing" or "passphrase" is to carry a note that it will be stored securely. Fields that are not required, such as an OKX sub-account, are to be marked clearly as `(optional)`.

**Two mandatory questions.** Before the credentials are accepted, the user must answer both of these:

1. "Do you confirm the API key has **read-only permissions**? (yes/no)"
2. "Do you agree to the **Tres Finance Terms of Service**? (yes/no)"

Claude is instructed to continue only when both have been confirmed.